# Design note: two signatures on MCP Events webhooks in the MCP Inspector

When the MCP Inspector web client receives webhook deliveries from a server's Events extension, at `POST /webhooks/events` on the UI port, a delivery can carry two kinds of signature. Only one of them is authoritative.

## `v1,`: the authority

The Inspector generates the signing secret for webhook delivery. You can **Copy** or **Regenerate** it, and it stays masked everywhere it is displayed, even in the Protocol and Network tabs. The `v1,` signature is an HMAC over that secret, and it remains the authority.

## `v1a,`: optional and informational

A server may additionally sign each delivery with ed25519, producing a `v1a,` signature. The public keys are published in the server's Server Card, the document that describes the server, at this path:

```
extensionsInfo["io.modelcontextprotocol/events"].webhooks
```

With **Use the Inspector's receiver** selected, the subscribe form lists those keys by `kid`, along with any egress IP ranges, provided the card is trusted. Trusted means the card came over HTTPS from the remote URL's own origin with no cross-origin redirect. Otherwise the form explains why the keys aren't used.

## What the log shows

Every delivery to the receiver gets one of four badges in the occurrence log:

- **v1a verified**
- **v1a failed**
- **v1a absent**
- **v1a not checked**

None of them gates anything. The Inspector never refuses a delivery on its `v1a,` result, so a delivery marked **v1a failed** still appears in the log for a server author to examine. Egress ranges are treated the same way: the form displays them, and the receiver does not enforce them.